GoMarble is a plugin listed in the Claude marketplace. Its listing describes it as "GoMarble's paid media agent inside Claude," meaning an agent for paid advertising work that a user reaches from within Claude. The listing names five ad platforms that it connects, Meta, Google, TikTok, LinkedIn and Microsoft Ads, alongside GA4, Shopify, Klaviyo and Search Console.